A video editor at a documentary company is nervous about automated cleanup. If a copied Zoom interview later turns out to be unusable, she wants to know whether the original can still be brought back.

That depends on one parameter, according to the Recording Download Pipeline guide in the partner-built Zoom plugin in the anthropics/knowledge-work-plugins repository. When Zoom meeting recordings are deleted through the API, `action: 'trash'` moves them to trash, where the guide says they are recoverable for 30 days. The alternative, `action: 'delete'`, deletes them permanently. The guide's own example uses `trash` and leaves the permanent option commented out, so the editor's team can keep that setting to preserve the 30-day window. In this code, `encodedUuid` is the URL-encoded meeting UUID:

```javascript
await axios.delete(
  `https://api.zoom.us/v2/meetings/${encodedUuid}/recordings`,
  {
    params: { action: 'trash' },  // Move to trash (recoverable for 30 days)
    // params: { action: 'delete' }, // Permanent delete
    headers: { 'Authorization': `Bearer ${accessToken}` }
  }
);
```